**Questions about Anthropic's "Build a tool-using agent" tutorial**

*Where does the tutorial start, and where does it finish?*
It builds a calendar-management agent on the Claude API in five stages, called rings, each a standalone runnable program. The first makes a single hardcoded tool call. Later rings grow it into a production-shaped agent that copes with multiple tools, parallel tool calls and errors. The final ring collapses all of that work into the SDK's tool runner.

*Which parts of the protocol does a reader meet along the way?*
All five: `tool_use` blocks, `tool_result` blocks, `tool_use_id` matching, `stop_reason` checking and `is_error` signaling.

*How does a program learn that Claude wants a tool?*
The request lists the available tools in a `tools` array next to the user message. If Claude determines that one of them should be called, the response's `stop_reason` is `"tool_use"`, and a `tool_use` content block names the tool, supplies a unique `id` for the call, and gives the arguments as structured `input`.

*What is the tool runner?*
It is an SDK abstraction, found under the beta namespace, that runs the agentic loop (call the API, run the requested tools, append results, repeat) on the developer's behalf. Error wrapping, result formatting and conversation management all happen inside it. The entry points are:

- Python: `client.beta.messages.tool_runner()`
- TypeScript: `client.beta.messages.toolRunner()`
- Java: `client.beta().messages().toolRunner()`
- PHP: `$client->beta->messages->toolRunner()`
- C#: `client.Beta.Messages.ToolRunner()`
- Go: `client.Beta.Messages.NewToolRunner()`

*How much does the last ring change?*
Its output is identical to the hand-written Ring 3. The program is roughly half as long, contains no manual loop, and keeps each tool's schema next to its implementation.